**Zoom's per-user daily limit on meeting and webinar create/update operations**

The per-user daily limit is a cap on how many meeting and webinar create/update operations one Zoom user can perform. According to the meeting lifecycle example in the Zoom plugin (`partner-built/zoom-plugin` in Anthropic's knowledge-work-plugins GitHub repository), the cap is 100 per day per user, and it resets at 00:00 UTC. The example covers it under error handling and treats an error message containing `Too many requests` as the sign of hitting it.